A timeout, a 429, or a 5xx response while Claude obtains credentials through Claude Tag's federated agent access can come from three places: your authorization server, your cloud provider's token exchange, or Anthropic's identity service. Backoff after a very recent failure has the same effect, and so can hitting the organization's limit on new identity tokens. Claude then reports HTTP 503 with either "credential injection temporarily unavailable; retry the request" or "injection capacity exceeded; retry the request".